After a week away, a product marketer returns to find that several calls happened without him, and he has a client conversation tomorrow morning. He needs to know what was said in his absence, where a pricing question has come up before, and what the client has already been told to expect. His team records and shares its calls with tl;dv, the AI notetaker and meeting recorder.

The listing for the tl;dv connector for Claude suggests three requests that span multiple meetings. Catching up is covered by "Give me the notes from the three calls I missed while I was out." Tracing a topic through the history looks like "Find every meeting where we discussed the pricing change." Preparation for the next meeting draws on earlier ones: "What did we promise Acme on the last two calls?" The connector's read access includes calls shared across his team and company.